"Verify authentication" and "Check rate limits" are steps four and five of the troubleshooting checklist in the partner-built Zoom plugin (anthropics/knowledge-work-plugins). For a Zoom REST API call, verifying authentication means confirming that the token is valid and that the scopes are present. Checking rate limits means monitoring the `X-RateLimit-Remaining` response header, which the same reference reads like this:

```javascript
const remaining = response.headers.get('X-RateLimit-Remaining');
```